**I sent the titles header on the first call of a conversation. Am I opted in from then on?**

No, it has to go on every call. Thinking titles, the short status lines that stream while Claude thinks and say what it's working on, are a beta feature offered on select models. Each Messages API request that asks for them must carry the beta header `thinking-display-titles-2026-12-01`. Setting `thinking.display` to `"titles"` on a request that lacks the header returns a 400 error.

With the Python SDK, the header goes in the `betas` argument of each `client.beta.messages.stream` call:

```python
betas=["thinking-display-titles-2026-12-01"],
```

Check the model too. The supported list includes `claude-opus-5-6`, `claude-sonnet-5-6`, `claude-haiku-5-5` and `claude-fable-5-2`, among others.